Safety Cases are the items that your reviewers handle in a workspace with Enterprise Frontier Safeguards (EFS) turned on. EFS is a beta feature, here on Claude Models on Google Cloud (Anthropic managed). Your team has 7 days to respond, and Anthropic's sending of the case is what starts that period. For this reason, a team that uses EFS needs to monitor the storage bucket that it connected.